When a separate worker decides whether and when to stop a job, any state returned at the moment of cancelling often just repeats what the next poll would show. That reasoning led SEP-2663 (MCP Tasks Extension, created 2026-04-27, Final and kept as a historical design record) to treat cancellation as a signal answered only by an ack. The method affected is `tasks/cancel`, which under the `2025-11-25` Model Context Protocol tasks design had returned a task showing its state right after the attempt.